TypeScript developers who want each self-hosted Claude Managed Agents session in its own container need a helper that hands over work items and leaves tool execution to the container. That helper is configured with four things: the API client, the environment ID, the environment key, and whether to post a stop signal automatically. It ships in the SDK's beta environments helpers at `@anthropic-ai/sdk/helpers/beta/environments`, under the name `WorkPoller`:

```typescript
new WorkPoller({client, environmentId, environmentKey, autoStop})
```